**Demanding a reason for each improvement**

Suppose a configuration change makes an agent's measured cost drop, but the usage data shows no sign of the cause that was predicted. One search procedure on Claude Platform discards such a change, because it wants both the moved number and the mechanism. It proposes a single change each round, evaluates it on the whole set, quits after three gainless rounds in a row, and finally re-tests its winner with fresh runs. These rules belong to the `hillclimb` command of the Claude API skill.